Questions about tool-call batching in agent loops, search triggering at low effort, or passing thinking blocks back unchanged can come up when moving from Claude Fable 5 to Claude Fable 5.1. The newer model also differs in writing density, formatting, effort levels, progress updates for users and the finishing of long tasks. All eight differences are addressed in Anthropic's "Prompting Claude Fable 5.1", which developers using Claude Mythos 5.1 should read too.